**Resume or start over? I've got half a report from Claude and a model that won't take the half as an assistant message.**

Both are valid on Claude 4.6 and later models and Claude Mythos Preview, where a partial assistant message in the last turn returns a 400 error. To resume, move the continuation into a user message and include the final text of the interrupted response:

```text
Your previous response was interrupted and ended with `[previous_response]`. Continue from where you left off.
```

Swap the placeholder for the text where your report stopped. Starting over means retrying the request, and that is the option to take when this is part of error handling or incomplete-response handling and a retry carries no UX penalty, meaning no cost to the user's experience.